For recurring, well-defined work such as bug reports, issue triage, migrations or dependency upgrades, even the prompt can be delegated in Claude Code. Doing so combines custom verification skills, the `/goal`, `/loop` and `/schedule` commands, and dynamic workflows, which orchestrate agents. As of June 30, 2026, `/schedule` and dynamic workflows were research previews. The article of that date, "Loop engineering: Getting started with loops," labels this combination the proactive loop.